A consultant reviewing a meal-kit company's Claude API bill has a usage report with one row per model. She needs to know which calls could be deferred for a discount, but the rows blend customer chat with background recipe tagging.

Batch processing can save up to 50% on standard-tier traffic that no one is waiting on, and a profile grouped only by model cannot reveal that split. The usage data has to be segmented first. Grouping by `service_tier` shows what already runs as batch, which has no further batch saving to offer. A finer `time_bucket_width` exposes scheduled spikes, such as a burst at the same hour each night that suggests an automated job. Those two views narrow the candidates but do not settle the matter, so she asks the company's developers which of the remaining traffic can actually wait.